Two teachers share lesson ideas online, one based in Madrid and the other in Bogotá. Both want Claude's menus in Spanish, and the one in Bogotá wonders whether she will be stuck with a version meant for Spain. The Claude web and desktop apps list Spanish twice, as Spanish (Spain) and Spanish (Latin America), so each teacher can pick the regional option that suits her. Portuguese works differently: the supported list includes it as Portuguese (Brazilian), which is the entry their colleague in Recife would select. Each of them makes the choice by clicking the profile icon in the lower left corner, going to the "Language" section, and selecting the variant.